URL image sources let Claude read a picture that is already hosted online, so the request carries an address rather than the image's bytes. The `source` object needs `"type": "url"` and a `url` field. Neither Amazon Bedrock nor Claude Models on Google Cloud (Google managed) offers this source type. A Messages API call to `claude-opus-5-6` with the Anthropic Python SDK, where `image_url` is the image's address:

```python
client = anthropic.Anthropic()
message = client.messages.create(
    model="claude-opus-5-6",
    max_tokens=1024,
    messages=[
        {
            "role": "user",
            "content": [
                {"type": "image", "source": {"type": "url", "url": image_url}},
                {"type": "text", "text": "Describe this image."},
            ],
        }
    ],
)
```